Imagine a request to `POST /v1/messages/batches` on Claude Models on Google Cloud (Anthropic managed) from a caller who doesn't hold `messageBatches.create`. Google Cloud rejects it with HTTP 403. The same rule covers the whole API: every route is tied to a single Google Cloud IAM permission, and the caller must hold it. These permissions all come from one Google Cloud service, `claude.googleapis.com`.